**Worked example: reading a redaction diff from Claude for Manufacturing**

The root-cause-capa skill in Anthropic's Claude for Manufacturing plugin has Claude present the redaction of an 8D (a problem report with numbered parts such as D2 to D5) as a reviewable diff, never a silent filter. Its sample table sets each change beside its reason:

| Location | Internal | Customer version | Why |
|---|---|---|---|
| D2 | "480 parts, $18,400 at standard cost" | "480 parts" | Cost |
| D4 evidence | "LOT-77219 from Example Steel" | "the implicated material lot" | Supplier identity |
| D4 evidence | "same cell that ran 4402 for Example Medical" | "the same cell" | Another customer |
| D3 | "Held at cell B by R. Nunes" | "Held at the cell" | Personnel |
| D5 | unchanged | unchanged | — |

In D2 the quantity survives and the dollar figure goes. Cost also covers scrap value, rework hours, internal rates and the escape's financial impact. A neighbouring category, internal process detail, would catch machine capability, cycle times, yields, and supplier pricing and terms.

The first D4 row drops Example Steel, because supplier identity is often commercially sensitive and sometimes contractually protected. The second drops Example Medical and 4402, since another customer's name, part, program or order does not leave.

R. Nunes disappears from D3 because operator and technician names come out by default. The customer needs to know that a work-instruction gap existed and was closed, not who was on shift.

Had removing the supplier left D4 unreadable, Claude would say so in the diff and the quality owner would decide. The customer is sometimes told that a material supplier is implicated without being told which, and sometimes the contract requires the name.